**Q: I've just been handed a company that nobody on our desk has covered before, and I need a full report plus something for the investment committee. Is there anything in Claude built for that?**

The initiating coverage research Skill in Claude for Financial Services fits that job. It covers business model analysis, competitive positioning, and financial performance review. Its outputs are an initiation report with an investment recommendation and price target, a detailed financial model with projections and valuation analysis, and an executive summary presentation for investment committee review.

Suggested sources are web search on key company developments, SEC filings (EDGAR), public company fundamentals (FactSet/CapIQ/Daloopa), and earnings transcripts (Aiera). The Skill is in research preview and limited to Claude for Financial Services users who sign up on the waitlist.